**Q: I submitted the manifest for my custom Claude Code Action GitHub App and GitHub is showing me a preview. What's left to do?**

Confirm the app name, which you can customize, and click "Create GitHub App". The app is created with all required permissions configured, and you are redirected to its settings.

Next comes the private key. Scroll down to "Private keys", click "Generate a private key", and download the `.pem` file. Keep that file secure.

The manifest route then joins the manual custom-app instructions in Claude Code Action's setup guide at step 3, where you install the app and go on to configure your workflow. Step 3 is to open the app's settings page, click "Install App", and select the repositories where you want to use Claude.